Priya runs a small online pottery shop whose orders, customer logins and product photos all live in a Supabase project. She already asks Claude for help drafting emails and planning stock, and she wonders whether she can look after the shop's backend from that same conversation instead of switching tools.

The Supabase connector, listed in the Claude marketplace, is built for this. It lets a person manage Supabase projects directly through Claude, and its stated scope is "databases, authentication, and storage," which matches the three parts of Priya's shop: the order data, the sign-ins and the photos. To set it up, she opens the Supabase listing on claude.com and selects "Add to Claude." After that, her Supabase projects are managed through Claude.